**Q: If the model hands the `Workflow` tool a huge list of subtasks, do they all launch at the same moment?**

They don't. The Claude API orchestration-mode example, whose `Workflow` tool runs subtasks as parallel subagents, applies two caps. `MAX_TOTAL_SUBTASKS` limits how many prompts a single call accepts; in Python the list is sliced with `all_subtasks[:MAX_TOTAL_SUBTASKS]`. `MAX_CONCURRENT`, set to 10, limits how many are in flight at once. The PHP port ignores that constant and runs subtasks sequentially.

Each accepted prompt passes through the result journal, a local JSON file that returns an earlier result for the same prompt if one was recorded. Failures are isolated too: one broken subagent degrades to an error string while the rest of the run continues.